**One of my Managed Agents deployments paused itself, and nobody on my team touched it. How can I tell what went wrong?**

An auto-pause is triggered by an error, and Claude's beta Deployments API represents that error with `BetaManagedAgentsDeploymentPausedReasonErrorObject`. It matches the `error.type` of the failed run, so you can line it up with the run that failed.

The type is a union of 14 variants. Three of them cover an archived environment, an archived agent and an environment that was not found:

```
BetaManagedAgentsEnvironmentArchivedDeploymentPausedReasonErrorObject
BetaManagedAgentsAgentArchivedDeploymentPausedReasonErrorObject
BetaManagedAgentsEnvironmentNotFoundDeploymentPausedReasonErrorObject
```

Eleven further variants exist beyond these, so code that inspects the error should not assume that it will be one of the three.